After an acquisition, an identity engineer found himself supporting two login systems: the original business signed in through Okta, the acquired unit through Microsoft Entra ID, and the two could not be brought together into one shared sign-in. For Claude Enterprise, that situation calls for splitting along identity lines. An organization is the boundary around members, groups, settings, and data, and a company with distinct identity providers that can't be joined runs one organization per identity boundary. Each is configured on its own, and the five rollout decisions repeat for each. The condition matters: the split applies because the providers can't be joined. He therefore planned two organizations, knowing that projects, conversations, artifacts, and custom skills in one would not be reachable from the other.